Next quarter, a restaurant menu digitizer will shift its Claude traffic from the Claude API to Claude Models on Google Cloud (Anthropic managed), with Claude Platform on AWS as the fallback choice. The developer worries about the nightly job that writes dish descriptions in bulk at half price, and has started sketching a homemade queue to replace it.

The queue is unnecessary. That nightly job relies on the Message Batches API, which processes many Messages API requests asynchronously for 50 percent less. Batch processing is available for the Messages API on all three platforms: the Claude API, Claude Platform on AWS, and Claude Models on Google Cloud (Anthropic managed). Each of them supports it with all models, and its status on each is stable.

Whichever platform the company picks, the job can stay a batch of Messages requests. Managed Agents is the exception, as batch processing is not available there.